A consultant named Wen has a separate Claude workspace for each of six clients. Setting up the seventh, she catches herself pasting in the same page about her firm's writing standards that sits in all the others.

Anthropic treats that as a signal. Her workspaces are Projects, and the guide "Skills explained," dated March 5, 2026, says Projects give Claude persistent context for a specific body of work, such as a company's codebase, a research initiative or an ongoing client engagement. Skills, which are folders of instructions, scripts and resources that Claude loads when relevant, teach Claude how to do something. A Project might hold all the background on a product launch, while a Skill could teach a team's writing standards or code review process. Copying the same instructions across multiple Projects means Wen should create a Skill for the standards and keep each client's background in its Project.